To translate a software manual, a localization agent reads hundreds of string files and glossary searches through tools. Each file matters for a few turns, and afterward it only occupies space in the conversation.

Among the context editing strategies on the Claude API, tool result clearing (`clear_tool_uses_20250919`) suits this best. It is meant for agentic workflows with heavy tool use, because older tool results such as file contents or search results are no longer needed once Claude has processed them. When context grows beyond the configured threshold, the API clears the oldest results.

The feature is in beta. In the Python SDK, the developer adds two arguments to `client.beta.messages.create`:

```python
betas=["context-management-2025-06-27"],
context_management={"edits": [{"type": "clear_tool_uses_20250919"}]},
```

Clearing invalidates cached prompt prefixes, so a team using prompt caching should set `clear_at_least`, which ensures a minimum number of tokens is cleared each time.